A command-line script that asks Claude Opus 5.6 for today's New York City weather can show the reply without waiting for the whole message. Using the Anthropic Python SDK for the Claude Messages API, the script passes the model, a token limit, the web search tool and the user message to one call, then loops over the incoming text.

```python
client = anthropic.Anthropic()

with client.messages.stream(
    model="claude-opus-5-6",
    max_tokens=1024,
    tools=[{"type": "web_search_20250305", "name": "web_search", "max_uses": 5}],
    messages=[
        {"role": "user", "content": "What is the weather like in New York City today?"}
    ],
) as stream:
    for text in stream.text_stream:
        print(text, end="", flush=True)
```

The call that opens the stream is `client.messages.stream()`, and the text comes from its `text_stream` attribute.